Rosa maintains the Linux build servers that her company's developers reach over SSH from Claude Desktop. Laptops in the office were on three different November 2026 releases, and her spreadsheet of which release carried which components had gaps.

The Claude Desktop release notes fill them. Version v5.11492.0 (2026-11-12) and v5.11492.2 (2026-11-13) both bundled Claude Code 2.1.321. The later build of 2026-11-13, v5.11492.5, moved the bundled Claude Code to 2.1.325. For administrators of SSH hosts, v5.11492.2 and v5.11492.5 listed the same SSH helper version: 87375cc7c944eb9d45c8d9267edc70a4b4827961.

Rosa can therefore record that a laptop going from v5.11492.2 to v5.11492.5 changed its bundled Claude Code from 2.1.321 to 2.1.325, while the SSH helper version stayed the same.